**`maxTurns` (TypeScript Agent SDK)**

`maxTurns` is a property of `Options`, the configuration object for the `query()` function in the TypeScript Agent SDK. It takes a `number` and sets the maximum number of agentic turns for that call. Its default value is `undefined`. The example limits a query to at most five agentic turns.

```typescript
import { query } from "@anthropic-ai/claude-agent-sdk";

for await (const message of query({
  prompt: "Hello",
  options: { maxTurns: 5 },
})) {
  console.log(message);
}
```